**Could VPC Service Controls be the reason data sharing for Claude Opus 5.6 isn't going through? If so, who can unblock it?**

It could well be. VPC Service Controls blocks data sharing by default, and that applies to Claude Opus 5.6 on Claude Models on Google Cloud (Google managed). When it protects your project, file a support case with Google Cloud to allow data sharing.

This matters because requests to Claude Opus 5.6 return a 403 error until data sharing is on, unless the project is approved to use the model with zero data retention. Data sharing gives Anthropic access to your prompts to that model and its responses, so leave it off and contact your account team if you need zero data retention.